Two models cooperate in a vulnerability report writer: one drafts the findings and can consult a second for guidance. The developer upgraded the drafting model to `claude-mythos-5-2`, left the consulted model as Claude Fable 5.1, and now gets a 400 error.

This setup is the advisor tool, which is in beta. The model doing the work is the executor, and the model it consults is the advisor, which has its own `model` setting. A Claude Mythos 5.2 executor accepts only two advisors, so the advisor's `model` must be `claude-mythos-5-2` or `claude-fable-5-2`. Naming Claude Mythos 5.1 or Claude Fable 5.1 as the advisor returns a 400 error. Change both model names in the same deployment. Claude Mythos 5.2 itself is open only to organizations verified through Anthropic's verification programs, such as the Cyber Verification Program.